About 90% agreement between a judge model and human labellers on clear-cut cases is the rough marker for an LLM-graded eval. A rate well under that usually means the judge's prompt should be revised again before anyone relies on its scores for model comparisons. Measuring the rate takes an independently human-labelled sample, and a few dozen examples generally suffice. These figures are given by the eval-audit-and-sweep skill from Anthropic's "Picking the Right Model" workshop, in the `audit.md` check titled "Calibrated against human labels."